**Memory or isolation: comparing Curative's agents Gwen and Brad**

The employer health insurer Curative operates two agents that treat memory in opposite ways, as described on claude.com on November 10, 2026.

| | Gwen | Brad |
|---|---|---|
| Job | Provider contracting | Selling Curative's plan to employers, mainly through brokers |
| Model | Mostly Claude Opus | Opus-based |
| Memory | None across deals; a run sees one provider | Keeps memories |
| Curative's view | Keep each run isolated | Works, but needs care |

CEO Fred Turner explained the hazard of stored notes: "You can end up making notes that are wrong and then get into these doom loops, where it has a bad memory that can never be cleared."

Gwen carries nothing from deal to deal, and Curative improves the system from outside the run. Turner hands Claude Code the same instruction every few days, asking it to sample the last 10,000 runs, flag anything weird, and open a PR (pull request) with a fix. By his account, the improvement loops come from running Claude Code across many historic conversations and asking how each could have gone better.

Inside a Gwen run, the team also settled on a simple design for redlining, the work of marking up contract changes. "We started off with, 'Oh, we'll have tools,' and that doesn't work that well, because redlining is quite complex," Turner said. What worked best was a single tool, run Python, with which the model does all the redlining through a docx library. Curative's recommendation is to begin an agent with one general tool of this kind.